Two nearly identical calls, two different permissions: a greenhouse-sensor company running Claude Models on Google Cloud (Google managed) wants to set encryption keys or buckets for a whole project, then separately for one user profile.

The project-level request sits under the organization path of the Admin API and takes an access token with the `org:admin` scope:

```
POST /v1/organizations/providers/google/projects/{project_number}/data_controls
```

The request for a single user profile is not under `/v1/organizations`, and its token needs the `user:developer` or `workspace:developer` scope instead of `org:admin`:

```
POST /v1/user_profiles/{user_profile_id}/providers/google/data_controls
```

Both are sensitive actions in a Claude Console organization, since they change where data is stored or how it is protected. A Console Admin API key cannot send either `data_controls` request, even when an admin has allowed API keys to perform sensitive actions. The developer uses an access token with the matching scope for each.